**Code Review check run and REVIEW.md size limits**

The Code Review check run became more informative in the Claude Code 2.1.280 release of September 22, 2026. REVIEW.md holds instructions for a review, and those instructions can be cut, or left out of a review, when they exceed a size limit. The release made the check run say when that happened, and its message names both the file and the limit.